A museum's audio-guide app uses an agent to draft exhibit scripts against a demanding checklist, and the developer thinks three rounds of revision are too few. In Claude Managed Agents, the graded revision loop starts with a `user.define_outcome` event, where the harness scores each iteration against a rubric of criteria. The number of iterations is controlled by that event's `max_iterations` field. The field is optional. Left out, it defaults to 3, and the highest allowed value is 20. To give the agent more room, the developer sets it to 10 in the Python SDK call, well inside the maximum.

```python
client.beta.sessions.events.send(
    session_id=session.id,
    events=[{
        "type": "user.define_outcome",
        "description": "Write the exhibit script as report.md",
        "rubric": {"type": "text",
                   "content": "- No placeholder text, TODOs, or empty sections remain"},
        "max_iterations": 10,  # optional; default 3, max 20
    }],
)
```